**Q: I keep seeing "Claude Agent SDK" mentioned. Is that something different from the Claude Code SDK I used a while back, or did I miss a product launch?**

You are looking at the same SDK under a new name. The Claude Code SDK was renamed to the Claude Agent SDK, and its documentation was reorganized along with it. The reason for the new name is scope: the SDK can be used to build AI agents for work beyond coding tasks, and "Agent" describes that better than "Code" did. If you have projects on the old SDK, expect to swap package names and imports, and check the breaking changes that Claude Agent SDK v0.1.0 introduced.